Small and medium-sized enterprises and their accounting firms that want Claude to answer questions about their books can look in the claude.com marketplace for a connector tied to their accounting software. One of the listings there covers an accounting and financial management platform used by exactly those SMEs and firms. That platform is Pennylane, and its marketplace page offers an "Add to Claude" button for the connector.